**Which error code goes with a 403 when deleting an RBAC group through the Claude API?**

The endpoint-specific one is `sandbox_egress_restricted`. The Delete RBAC Group endpoint, `DELETE /v1/organizations/rbac_groups/{rbac_group_id}`, can fail with HTTP status 403 and that string as the value of `error.details.error_code` in the response body.

Check the field instead of inferring the code from the status, since the endpoint can also return the Claude API's general HTTP errors. Its other two specific codes, `rbac_group_grants_owner_access` and `rbac_group_owner_access_unconfirmed`, come with status 400. Delete RBAC Group is a beta endpoint in the RBAC Groups API, which is available to Claude Enterprise organizations only.